**`mcpPersistentAlwaysAllowEnabled` in Claude Desktop**

`mcpPersistentAlwaysAllowEnabled` is a boolean managed configuration key for Claude Desktop, described as "Allow persistent tool approvals". It first shipped in v1.24012.9 on 2026-07-24. That spelling is the MDM (mobile device management) key name, used when the setting is deployed through a plist or the registry. A local configuration file or a bootstrap remote configuration expresses it as JSON, where it sits under `mcp` with a shorter name:

```json
{
  "mcp": {
    "persistentAlwaysAllowEnabled": true
  }
}
```